**Q: Something odd came up in testing. A user scrolled up, clicked a button on an old copy of my chat widget, and it posted a message even though a newer copy had already rendered. What do I do about that?**

The `build-mcp-app` skill in the `mcp-server-dev` plugin calls this supersession. Each call to an MCP app tool mounts a new iframe, and earlier instances of the widget stay mounted in the transcript. A click on a stale widget can therefore still call `sendMessage`, which injects a visible message into the conversation, after a newer widget has rendered. The skill's `apps-sdk-messages.md` reference recommends detecting this with a `BroadcastChannel` shared by the widget instances, and making the older instances inert once a newer one announces itself.